An engineer on a greenhouse-monitoring assistant notices the measured size of a long advice thread is smaller than expected. The thread runs on `claude-opus-5-5`, and its system prompt was edited partway through. He searches the counting response for a list of what was removed and finds none.

Both observations match how token counting works on the Claude API. A thinking block fails the prefix check when earlier content changed after Claude produced it, and `thinking.block_binding.prefix_mismatch_behavior` set to `"drop_block"` drops such blocks. Token counting leaves dropped blocks out of the count, and it returns no `input_transformations` array.

To learn which blocks were dropped, read a Messages response sent with the beta header `anthropic-beta: thinking-binding-controls-2026-08-01`. There, `input_transformations` sits beside `usage`, with entries like this:

```json
{
  "type": "thinking_dropped",
  "path": "messages.1.content.0",
  "reason": "prefix_binding_mismatch"
}
```

The reason `prefix_binding_mismatch` points to a change that his code needs to fix.